Server-side fallback is a beta feature of Claude Platform in which the Claude API takes a request that a model refused, retries it on another model, and returns a single response to the caller. Requests turn on the beta with the header value `server-side-fallback-2026-07-01`. Two platforms offer it, both in beta: the Claude API and Claude Models on Google Cloud (Anthropic managed).